# Timeline of a report-builder Run

The report-builder skill belongs to Anthropic's Small Business plugin in the anthropics/knowledge-work-plugins repository on GitHub. Its purpose is to let an owner describe a recurring report once in plain English and then rerun it on demand or on a schedule. The instructions give Claude this sequence.

**Step 1: Search for a saved definition.** Claude reads `reference/saved_reports.md` and looks in the working directory for `report-definitions.md`, the fallback location used when the skill folder isn't writable. A request such as "run the weekly one" or "same report as last time," or the name of a report already defined, sends the run directly to Step 4 with no new interview.

**Step 2: Write the spec.** For a new report, the description is resolved into the format of `reference/report_spec.md`. The spec records metrics (each named, with formula and source), grouping (by location, product, customer, channel or rep), comparison (versus prior period, last year or target), period (the window a run covers) and cadence (one-off, weekly, monthly or quarterly).

**Step 3: Confirm once.** The spec is shown back as a compact block for one confirmation. A correction is applied immediately, and the owner is not asked to confirm again.

**Step 4: Pull the data.** All source calls go out in one parallel batch, mapped from metric to tool by `reference/data_sources.md`. A source that errors or returns nothing is recorded, and the run continues without it.

**Step 5: Compute and check.** Every metric in the spec is computed, and the results are sanity-checked before anyone sees them.

**Afterward: deliver and save.** The owner receives a chat summary and an XLSX workbook, and the definition is saved for later runs.